The default outcome of a failed preserved-thinking check is a 400 error. It occurs when a request to the Claude API replays a `thinking` block that no longer matches its conversation (the system prompt, tools and earlier messages recorded in its `signature`) and the API enforces the check. The check applies only to models with preserved thinking, such as Claude Fable 5.2 and Claude Haiku 5.5. Dropping the block instead happens only when the caller opts in.